The remote Microsoft 365 connector is a connector for Claude Desktop that Anthropic hosts. If an organization that uses the Enterprise Admin Console configures it, the connector's tool inputs and outputs pass through Anthropic's infrastructure. In these deployments, prompts and model responses go to the organization's inference provider and tool calls go to the configured connectors, so this connector's traffic follows a path that includes Anthropic.